The closing-checklist skill's handoff schema, in Anthropic's corporate-legal plugin (claude-for-legal repository), goes beyond its required fields with three further groups: consent or third-party action, corporate action and timing. The skill says the schema covers the full range of pre-closing actions, not just consents.

```yaml
  # Consent / third-party action fields
  counterparty: "[e.g., Dunmore Holdings LLC]"
  guarantor: "[e.g., Buyer parent guaranty required, or N/A]"
  conditions: "[any substantive condition the counterparty attached — e.g., 'replacement guaranty from buyer parent required before consent effective']"
  notice_deadline: "[e.g., 30 days prior to closing, or specific date]"

  # Corporate action fields
  approval_body: "[Shareholders | Board | Committee | Regulator]"
  approval_threshold: "[e.g., 75% disinterested stockholder vote for §280G cleansing]"
  statutory_or_charter_source: "[e.g., IRC §280G(b)(5)(B); Charter Art. IV §2]"

  # Timing
  estimated_time_to_complete: "[e.g., 30 days]"
  must_occur_before: "[e.g., closing | signing | end of hiatus period]"
```